Consider a fallback that sends turn three of a conversation to `claude-sonnet-5-6` after turns one and two ran on `claude-opus-5-6`. Prompt caching on the Claude API is per-model, so the switch is a divergence even when the prompt text is untouched. A router or an A/B test has the same effect. Keeping a single fixed model for the cached conversation avoids it. Cache diagnostics, which compares each opted-in request with the previous one, names this case `model_changed`.